**How to plan a week and fill gaps in a board with Trello on Claude**

This guide covers two requests that the Trello connector on Claude is meant to handle, based on its entry in the Claude marketplace.

**1. Find and add the connector.** The entry is at claude.com/marketplace/plugins/trello, carries the tagline "Get things done in Trello", and has an "Add to Claude" link. According to that entry, the Trello MCP server behind the connector allows Claude to work with your Trello boards, cards and tasks through natural language. After configuration, you can manage your to-dos with no need to switch tabs.

**2. See what is due and set time aside.** One listed use is getting a clear view of what is on your plate and scheduling time to get it done. The example prompt puts both parts in one sentence:

> "Show me any Trello cards due this week and book focus time on my calendar to get them done."

The first half asks for the cards with due dates this week, and the second half asks for focus time on the calendar to finish them.

**3. Complete an existing board.** Another listed use is enriching Trello content without opening the Trello app. The example concerns wedding planning:

> "Review the tasks I have on my wedding planning board and add anything missing."

Here Claude is asked to go over the tasks already on the board and then to add whatever the plan lacks.